A coding agent streams its work into an editor panel. Midway through emitting a call to its file-editing tool, the response ends in a refusal, and the backup model that usually takes over never appears.

The agent has server-side fallback turned on, the Claude API beta (header `server-side-fallback-2026-07-01`) in which the API retries a refused request on another model. Timing explains the gap here. A refusal that arrives while a tool-use block, the content block carrying a tool call, is still open in a stream isn't retried by the API.

The developer therefore needs a path in the agent's own code for this case. The agent should retry the request itself and redeem the fallback credit when it does.